Three wind farms each host their own kubeadm cluster running a turbine-inspection summarizer. When the operator's engineer checks the issuer on each, all three answer `https://kubernetes.default.svc.cluster.local`. She considers pasting all the clusters' keys into a single registration to save effort.

Workload Identity Federation (WIF) has a specific practice here. A federation issuer tells Anthropic how to validate a cluster's token signatures, and in `inline` JWKS mode it holds keys you paste in. When clusters share an issuer URL, every cluster's JWKS should become a separate federation issuer, with each rule bound to that one issuer.

From inside each cluster, she fetches the keys:

```bash
kubectl get --raw /openid/v1/jwks
```

She registers an issuer with the contents of that cluster's `keys` array, without the `{"keys": [...]}` wrapper, then sets that site's rule's `issuer_id` to the matching `fdis_...` ID. Three clusters mean three issuers.